**Who sent the most Claude requests this month?**

To rank an organization's users, service accounts, and API keys by request count, query a month of usage with one row per attributed identity. The identity is read from `row.group.actor` and its count from `row.usage.requests`. Python code gets this from `client.beta.organization.analytics.usage.list` in the Usage and Cost Analytics API, currently in beta. Results arrive 25 to a page here, and the loop continues through later pages automatically.

```python
import anthropic

client = anthropic.Anthropic()

actors = client.beta.organization.analytics.usage.list(
    starting_at="2026-09-01T00:00:00Z",
    ending_at="2026-10-01T00:00:00Z",
    group_by=["actor"],
    order_by="requests",
    limit=25,
)

for row in actors:
    print(row.group.actor, row.usage.requests)
```